**Permission prompts in Claude Code project threads**

A permission prompt is how a thread in a Claude Code project asks for your approval. Projects, in public beta on Pro, Max, Ultra, Team, and Enterprise plans, give you one conversation where Claude starts a thread for each task. The prompt appears inside the thread that raised it, and that thread waits until you answer it there. Telling Claude in the project conversation to proceed doesn't count as an answer, so the thread keeps waiting. To respond, click the thread in the conversation or its row in the **Threads** tab of the Overview pane.